**People mention "task design" when reviewing evals for Claude apps. I'm new to this. What does that actually cover?**

Task design is the part of an eval audit that looks at the test cases themselves and asks whether they are right. It concerns three things: what is being asked, what counts as correct, and whether the case set as a whole can distinguish between the systems being compared. The first two apply to individual cases. The third applies to the collection: if you are comparing two prompts or two Claude models, the set has to be able to tell them apart. The harness that runs the cases and the grader that scores them are reviewed in their own groups of checks.